**A status dashboard goes blank after blocking results**

A survey analytics firm classifies free-text answers overnight with batch processing on Claude Platform on AWS, the Anthropic-operated platform accessed through an AWS account. A small dashboard looks up each batch to show its details. To keep the dashboard from downloading outputs, a developer adds this IAM statement to its role:

```json
{
  "Effect": "Deny",
  "Action": ["aws-external-anthropic:GetBatchInference"],
  "Resource": "*"
}
```

The dashboard now cannot read the batch's details either. That outcome follows from how the action is mapped: `aws-external-anthropic:GetBatchInference` authorizes both the batch metadata route and the batch results route. Denying it blocks both reads together.

The action suits a role that should read neither a batch's metadata nor its results. For a dashboard that must read the metadata route, the role needs `GetBatchInference` allowed, and that same grant also authorizes the results route.